# How to give a Claude Code mod's buttons a hotkey and a first focus

A Claude Code mod is a plugin that draws interface elements, such as a `Button`, from a JavaScript `ui.render` hook. These steps make its buttons quick to reach from the keyboard.

**1. Add a `hotkey`.** The value is a single digit or a single lowercase letter, for example `hotkey: 'a'`.

**2. Pick the starting control.** Put `autoFocus: true` on the control that should be focused when the pane opens. `true` is the only accepted value, so leave the prop off every other control instead of writing `false`.

```javascript
let count = 0

on('ui.render', { component: 'Pane' }, async ($, e, next) => {
  if (e.requestId !== 'counter') return next(e)
  const { Box, Text, Button } = $.ui.resolve(e)
  return Box({
    flexDirection: 'row',
    columnGap: 1,
    children: [
      Button({
        key: 'add',
        label: 'Add one (a)',
        hotkey: 'a',
        autoFocus: true,
        onPress: async () => {
          count = count + 1
          $.ui.invalidate('ui.render')
        },
      }),
      Text({ children: ['Count: ' + count] }),
    ],
  })
})
```

**3. Make the key visible in the terminal.** The default bracketed style draws like `[ Add one ]` and hides the hotkey, which is why the label above spells out `(a)`. The alternative is `plain: true`, a style that draws like `1: One`, with the key in view.

**4. Check the other apps.** The Desktop app displays the hotkey as a small key next to the label, or next to the button's children when it has any, and does so for bracketed and plain buttons alike. The VS Code extension draws only the label and ignores the hotkey, so users there click the button or press Enter on it. `autoFocus` also has no effect in the VS Code extension: the control appears as though the prop were absent, and the code needs no change.